**`skipWebFetchPreflight` in Claude Code settings**

`skipWebFetchPreflight: true` disables the WebFetch domain safety check, the step in which Claude Code sends a requested hostname to `api.anthropic.com` for comparison with Anthropic's safety blocklist.

```json
{
  "skipWebFetchPreflight": true
}
```

With the check off, the WebFetch tool attempts to retrieve any URL without consulting the blocklist. Combine the setting with `WebFetch` permission rules if you need to restrict which domains Claude can reach.